**How do I check that Workload Identity Federation works from my AKS pod? What should success look like?**

Run the token exchange from inside a labeled pod, meaning one set up for Entra Workload Identity on Azure Kubernetes Service (AKS). Workload Identity Federation lets that pod trade its Microsoft Entra-issued token for a short-lived Anthropic access token at `POST /v1/oauth/token` on the Claude API. When the exchange succeeds, the status is `200` and the response contains two things to look for: an `access_token` that begins with `sk-ant-oat01-`, and an `expires_in` value counted in seconds. The pod then uses that access token to call Claude.